**Questions and answers: how a memory store reaches a Managed Agents session**

*What exactly gets attached?*
A memory store, which in Claude Managed Agents (beta) is a workspace-scoped set of text documents optimized for Claude. On attachment it appears inside the session's sandbox as a mounted directory, and the agent's ordinary file tools read from and write to it. Amazon Bedrock is the exception, using memory tools that the service runs.

*Do I need to tell the agent where the directory is?*
The platform does that for you. For every mount, a descriptive note is added to the system prompt automatically, pointing the agent to the right place.

*Is the directory live on a self-hosted sandbox?*
It is not. The environment worker that you run downloads every attached store before the agent's tools start, and it then keeps the local copy synchronized with the store.

*Can every self-hosted session have one?*
No. The beta covers the Claude API, Amazon Bedrock, Claude Platform on AWS, and Claude Models on Google Cloud (Anthropic managed), but on the last two, sessions on self-hosted environments can't use memory stores.

*Which beta header goes on the attach request?*
Use `managed-agents-2026-04-01`. Attaching is done through a session endpoint, and session endpoints take that header.

*And on calls to the store itself?*
Outside Amazon Bedrock, those use `agent-memory-2026-07-22`. If you set headers yourself, substitute it for `managed-agents-2026-04-01` and don't add it as a second beta, because a memory store request carrying both fails with a `400` error.